**Escalation path for disabling the Compliance API**

*I'm writing our internal runbook for Claude administration. One step says to turn off the Compliance API with its toggle. What should the fallback line say for an admin who finds that they can't?*

Have it send them to Anthropic. An organization that can't turn off the Compliance API on its own should ask its Anthropic account team or Anthropic support, at https://support.claude.com.

Two notes belong next to that line. First, one known case is a Claude Console organization with Enterprise Frontier Safeguards, which can't turn the Compliance API off itself because Safety Cases and Access Transparency need it. Second, activity and transcripts that aren't captured while the API is off can't be recovered later.